**Edge cases in quote-build's hours rules**

`quote-build` in Anthropic's Claude for Manufacturing plugin takes hours from a ladder of ranked sources called rungs. A routing for an earlier drawing revision is shown as superseded and never prices the new revision; hours come from the next rung. Actuals that agree to within 1% are marked `probable_standard` and never rank above a geometry-derived estimate. A geometry estimate still in `draft` supplies no hours without the estimator's say-so in the run, recorded on the internal sheet. A Plant context value tagged `assumed` is used, labelled, and named as a variance driver where it explains more of a gap than the threshold.